**`enabledPlugins` and `extraKnownMarketplaces` from an added directory**

`enabledPlugins` and `extraKnownMarketplaces` are the only two settings keys that Claude Code reads from a directory added with `--add-dir`. The limit covers both settings files in that directory, `.claude/settings.json` and `.claude/settings.local.json`. Every other key in those files stays unloaded. The two permitted keys are not guaranteed either, because there are cases in which Claude Code skips them.